"Aren't 'how it works' and 'how it helps the patient' the same paragraph?" a biomedical engineer asks while preparing notes on a battery-powered implant for a trial protocol. The clinical-trial-protocol skill in Anthropic's anthropics/healthcare repository treats them as two items in the detailed device description of Section 6.1. Principle of operation explains how the device works at a technical level. Mechanism of action explains how the device achieves its clinical effect. The description also covers physical characteristics (size, weight, dimensions, shape), all materials in contact with tissue or blood, and each major component with its function. Two items appear only if applicable: the power source (battery type, recharging, expected life) and software or firmware (version and key functions). For this implant, the power source item applies, so the engineer's notes should include battery details.